**Why one self-hosted session doesn't see another's memory write right away**

Two running Claude Managed Agents sessions that share a memory store can briefly hold different contents when they are self-hosted. The writer has to upload its change, and the reader has to pull it down, so the update shows only once each side has synced. Expect that delay to be well under a minute in typical cases, against near-immediate visibility between cloud sessions. The cause is the interval-based sync that `EnvironmentWorker`, the Python, TypeScript or Go SDK worker, uses for memory stores.